# How Claude's OpenAI SDK compatibility layer reads each message role

Anthropic's OpenAI SDK compatibility layer lets an official OpenAI SDK send Chat Completions requests to the Claude API. Each entry in the `messages` array has a role, and the role determines which fields are honored, ignored or rejected.

**System and developer.** The OpenAI API permits these messages anywhere in a chat. The compatibility layer does not keep them in place. It lifts all of them out, an operation called hoisting, joins them with one newline character (`\n`) between each, and passes the result as the top-level `system` field, which precedes every message. Their `content` is fully supported in this hoisted form, and `name` is ignored.

**User.** Plain string content works, as do array parts of type `text`. For an `image_url` part, the `url` is fully supported and the `detail` sub-field is ignored. The message's `name` is ignored too. Parts of type `input_audio` or `file` are treated more strictly: they produce a 400 error.

**Assistant.** Earlier assistant turns can carry string content, `text` parts, `tool_calls` and `function_call`, all with full support. The layer ignores content parts of type `refusal`, along with the `audio` and `refusal` fields.

**Tool.** A `tool` message may hold a string or an array of `text` parts, and its `tool_call_id` is fully supported. Any `name` on it is ignored.

**Function.** String content is fully supported for the `function` role. Its `name` field is a special case: the request must include it, yet the value is ignored.